No one at the ferry operator has handled a flagged agent before, and the timetable assistant they run on Claude Managed Agents has just been flagged by risk detection. The administrator wants to learn what happened and prevent a repeat. The investigation follows these steps:

1. Open the findings from the email or the **Risk detection** page.
2. Expand a finding, read **What Claude found**, and check the evidence under **From the transcript**.
3. Optionally click **Pause agent** to stop the agent first. This ends the sandboxes of all its sessions, and resuming doesn't restore them.
4. Apply the fix recommended under **What to do**.
5. Interrupt running sessions, then update each session's tools or archive it. An archive can't be undone and can lose files.

Coordinators and clients pinned to the old version also need updating.